**Q: Can I pass the raw Slack message as the title of a Claude Managed Agents session? I assumed a title was free text.**

Clean it first. According to the Claude Cookbook's Slack data analyst bot recipe (April 8, 2026), session titles are capped at 80 characters and can't contain Unicode control or format characters. Slack sometimes inserts those characters into message text, so a short question that looks normal can still break the rule. The recipe handles both limits in one Python expression passed to `client.beta.sessions.create`, a beta call in the Anthropic Python SDK:

```python
title="".join(c for c in question if c.isprintable())[:80]
```

The `isprintable()` filter removes the non-printable characters from the user's `question`, and the slice keeps the first 80 characters of what remains.